"Quick Probes", step six of the Meeting SDK React Native runbook in the Zoom plugin for Claude, lists three things to test in a Zoom Meeting SDK app. Initialization and authentication should succeed before any join or start attempt. The join/start flow should complete once on the target platform without stale state. The core media controls, which are audio, video and share, should respond to expected events.